**.xlsx or .docx in a Claude `document` block: supported or not?**

Neither one is supported by the `document` content block. Convert such files to plain text yourself, then include that text directly in the message. With the Python SDK, read the converted file and interpolate the string into a `text` block along with your instruction:

```python
import anthropic

client = anthropic.Anthropic()

with open("document.txt") as f:
    text_content = f.read()

response = client.messages.create(
    model="claude-opus-5-6",
    max_tokens=1024,
    messages=[{
        "role": "user",
        "content": [{
            "type": "text",
            "text": f"Here's the document content:\n\n{text_content}\n\nPlease summarize this document.",
        }],
    }],
)
```

Two cases call for another route. A .docx containing images should be converted to PDF first, and a dataset you want analyzed should go to the code execution tool in a `container_upload` block.